**Pairing session: giving a support agent its tools on Claude Managed Agents**

*Two engineers are configuring an agent that answers product questions.*

**Ines:** It has to search the web, look up tickets and draft refunds. Where does each capability come from?

**Tomas:** Claude Managed Agents has a built-in toolset and custom tool definitions. The refund drafting is our own logic, so I would write it as a custom tool. Tickets already sit behind an MCP server, so we use the MCP connector.

**Ines:** Do we put the ticket system's credential on the agent?

**Tomas:** Only the MCP server declaration goes on the agent. The credential comes from a vault and is injected at the session. We create the vault, add the credential, and later rotate it or archive the vault. Vaults support OAuth refresh too.

**Ines:** I want web answers to come from our own help site.

**Tomas:** Web search and fetch can be restricted with `allowed_domains` or `blocked_domains`. Those fields have rules and can produce validation errors. They are also not the only controls, because `allowed_hosts` and our organization's Console web settings apply in a session as well.

**Ines:** And refunds should not get the same treatment as a search.

**Tomas:** That is what permission policies cover. The three types are `always_allow`, `always_ask` and `auto`, and `auto` has three outcomes. Per-tool config is supported, so we can decide for the refund tool separately from search.

**Ines:** What do we look at when checking this afterwards?

**Tomas:** The events. They carry two permission fields, `evaluated_permission` and `evaluation`.